Two days in 2025 closed out the oldest retired models on the Claude API, Microsoft Foundry, Claude Platform on AWS and Anthropic managed Google Cloud. Oct 28 removed `claude-3-5-sonnet-20241022` and `claude-3-5-sonnet-20240620`, the two IDs of Claude Sonnet 3.5. Jul 21 had already removed `claude-2.0`, `claude-2.1` and `claude-3-sonnet-20240229`, which are Claude 2.0, Claude 2.1 and Claude Sonnet 3. Google managed Google Cloud and Amazon Bedrock are not bound by either date.